"Reference do not embed" is the principle that Brendan MacLean follows when writing Claude Code skills for Skyline, the open source protein analysis software he maintains at the University of Washington's MacCoss Lab. A skill, in this sense, is a piece of expertise in an open format that an agent can load. Under the principle, each skill points into a central documentation knowledgebase rather than duplicating its content, which keeps the skills lightweight and easy to maintain.